**Q: In our monorepo nearly every directory has its own Claude Approvals policy file. Is there a cap on how many one pull request can pull in?**

Yes. Keep each pull request to 64 policy files that total at most 1 MiB. The count covers policy files in the directories of the changed files and in all their parent directories, leaving out the root policy file.

Past either limit, the **Claude Approvals** check can show **Action required** with the title **Too many policy files apply; split the change** or **Policy files too large; split the change**. You have two fixes: split the pull request by directory so fewer policy files apply to each part, or reduce the number or size of those policy files.